**Using gcloud credentials to create an environment**

To create an environment from Google Cloud (Anthropic managed), a developer obtains an access token from the gcloud CLI's application default credentials and sends it as a bearer token:

```bash
-H "Authorization: Bearer $(gcloud auth application-default print-access-token)"
```

The project and workspace are identified by segments of the address itself, filled from two environment variables. The POST for this beta Create Environment call targets `https://claude.googleapis.com/v1/projects/$ANTHROPIC_GOOGLE_CLOUD_PROJECT/locations/global/workspaces/$ANTHROPIC_GOOGLE_CLOUD_WORKSPACE_ID/invoke/v1/environments`.